"Claude isn't on in this channel yet." is how a notice begins when someone mentions `@Claude` in Slack while Claude Tag setup is still in progress. Claude Tag is turned on only once the **Launch Claude Tag** step is finished. Complete setup and then mention `@Claude` again. This notice is distinct from the one shown in a channel that was turned off after launch.